**Send-ready drafts from a thread in Claude Tag**

Claude Tag turns a Slack thread into a send-ready draft when you ask in that thread, for example once the discussion has settled what an announcement should say. The prompt names three things: the format, the length and the material that the draft should match.

```text
@Claude turn this thread into an announcement draft I can send to the customer list. Keep it under 200 words and match the messaging doc linked above.
```

A prompt of the same shape produces a decision doc or a status memo.